A mother wonders what happens when her son wanders off the lesson in a math chat, or gets discouraged after several wrong answers. In Rori, the math tutor from Rising Academies, Claude has a role in both cases. When students ask off-topic questions, Claude uses retrieval augmented generation (RAG), a method in which a model draws on retrieved material to form its reply, to keep the interaction appropriate and educational and to redirect the conversation to the learning objectives. Claude also powers soft-skill discussions about learning mindset, normalizing mistakes as part of learning, and goal-setting. According to Anthropic's case study, the system incorporates strict safety guardrails specifically designed to protect young users throughout these interactions.